The Workspaces page in the Claude Console (platform.claude.com/settings/workspaces) is the starting point for turning on the beta Enterprise Frontier Safeguards (EFS) on Claude Models on Google Cloud (Anthropic managed). Create a new workspace there even if you already have some; the Default Workspace can't use EFS. Then select the **Enterprise Frontier Safeguards** card, your storage, and your customer-managed key if you use one, and save a single time at the end. Hold all requests to the workspace until you reach the setup check, the third part of setup.